An individual who wanted to install a skill had two destinations to choose from as of January 2026. One was Claude.ai, where the downloaded folder, zipped when necessary, is uploaded under Settings > Capabilities > Skills. The other was Claude Code, which takes the folder in its skills directory. Anthropic lists these steps under the heading "Current distribution model (January 2026)" in "The Complete Guide to Building Skills for Claude."